An operations director needs to know how many dollars her developers' AI coding sessions consume and what kind of usage drives that figure. Two Claude Code telemetry metrics cover this, according to the Claude Code ROI guide in the `anthropics/claude-code-monitoring-guide` repository.

`claude_code.cost.usage` reports cost per session in USD and is meant for budget tracking and cost analysis. `claude_code.token.usage` reports token consumption by type (input, output and cache) and is meant for understanding usage patterns and optimizing costs. The first gives the amount spent, and the second shows the consumption behind it.

Once the metrics flow into Prometheus, the metrics system the guide sets up, these queries return total cost across all sessions and tokens split by type:

```promql
sum(claude_code_cost_usage_USD_total)
sum(claude_code_token_usage_tokens_total) by (type)
```